# The Claude Cookbooks: Purpose, Prerequisites and Organization

The Claude Cookbooks, kept in the GitHub repository anthropics/claude-cookbooks, are a collection of code and guides designed to help developers build with Claude. The material is meant to be reused directly: the cookbooks offer copy-able code snippets that a developer can integrate into his or her own project.

Getting the most out of the examples requires a Claude API key. The code is primarily written in Python, but Python is not a limit on who can use the ideas. The concepts can be adapted to any programming language that supports interaction with the Claude API.

Developers who have not worked with the Claude API before are pointed elsewhere first. The repository's README recommends beginning with the Claude API Fundamentals course to get a solid foundation. That course lives in a different repository, anthropics/courses, inside the folder named `anthropic_api_fundamentals`.

The individual guides and notebooks are called recipes, and the README indexes them in a table of recipes with five categories, in this order:

1. Capabilities
2. Tool Use and Integration
3. Third-Party Integrations
4. Multimodal Capabilities
5. Advanced Techniques

A newcomer's path therefore runs through two repositories. It starts with the fundamentals course in anthropics/courses and continues in anthropics/claude-cookbooks, where the reader, API key in hand, picks a recipe from one of the five categories and copies its snippets into a project, translating from Python if the project uses another language.